**One state change per `download_id`**

`download_id` is the identifier your application assigns to a download when reporting it in `state_changes`, the event list of a `browser_state` block in the Claude API's browser use tool (`browser_toolset_20260801`). Within one block it may appear in a single entry only. Every entry is limited to the fields its `type` declares, so `size_bytes` fits `download_completed` but not `download_started`:

```json
{ "type": "download_started", "download_id": "dl-1", "url": "https://example.com/pricing/price-list.csv" }
```

An empty `state_changes` array is invalid too; omit the field or the whole block instead.